Two Claude products power a wedding planning company's software. Couples chat with an assistant streamed from the Messages API, and a vendor-scouting agent runs on Claude Managed Agents (beta on the Claude API and Claude Platform on AWS). The developer hopes to write one function that notices when a safety check cuts a reply short.

That event is a streaming refusal: a safety classifier stops a response for a possible policy violation. Each product reports it differently, so the function needs two branches.

* **Messages API:** the stream ends with `stop_reason` `"refusal"`, and the `message_delta` event carries `stop_details` with a `category` and an `explanation`.
* **Managed Agents:** the refused turn ends and the session goes idle. On the `session.status_idle` event, a value of `"refusal"` in either `stop_details.type` or `stop_reason.type` marks the turn as refused.